**Q: With `$.telemetry.mark` in Claude Code, I believe failures need a reason but successes can't have one. Is that the rule?**

That is the rule. In Claude Code's built-in `telemetry` mod, `mark` records one use of a feature and takes a `kind` of `ok`, `sad` or `bad`. A `reason`, which is a snake_case token, is required on `sad` and `bad` and refused on `ok`.

```js
$.telemetry.mark({ feature: "export", kind: "ok" })
$.telemetry.mark({ feature: "export", kind: "bad", reason: "write_failed" })
```

Adding a `reason` to the first call, or dropping it from the second, breaks the rule, and the entry is refused before anything is queued.